How to build and deploy a production-grade agent at scale was the topic of one session at Code w/ Claude 2026. The approach it covered relied on Managed Agents, on the Claude Platform, which Anthropic describes as handling the infrastructure layer that agent developers once had to build on their own. That session was titled "How to get to production faster with Claude Managed Agents."